Friday evening, a grant-writing tool queues long drafting tasks for Claude, set up so that a task can stop partway and be continued later. Collection happens on Monday. The developer finds drafts that are labeled successful but are unfinished, and wonders whether a weekend is too long to leave them.

It can be. When requests in the Message Batches API use Resumable Messages, a result of type `succeeded` can be a paused turn instead of a completed one. A paused turn is continued with its resumption token, and that token can expire soon after the batch ends.

The fix is in scheduling and in one added check. Poll the batch until `processing_status` is `ended`, read the results right away, check each `succeeded` result for a pause, and promptly resume any paused turn. Holding the results for a later collection risks finding tokens that have already expired.